A consultant who helps a family bakery with its software wants to know which mistakes Claude is warned about when it handles customer reviews. The list is in Anthropic's GitHub repository anthropics/knowledge-work-plugins, where the Small Business plugin's review-reputation skill keeps a reference file at `small-business/skills/review-reputation/reference/gotchas.md`.

The file is a catalog of common mistakes. Each entry names one gotcha, such as posting a public response without approval or blending rating averages across platforms. A "Why it matters" explanation follows, and then a bad approach is set against a good one under the headings "✗ Bad" and "✓ Good". For any mistake on the list, the consultant can read the reason it causes harm, what the wrong behavior looks like, and what Claude is told to do instead.